# Pre-Launch Checklist for an Agent That Uses Claude Async Tools

Before you ship a Claude API tool loop that answers slow calls with `status: "running"` and sends their outcomes later, confirm that the model supports async tools. Then work through these items.

**Eligibility**

- [ ] Every call that gets a running result belongs to a custom tool that the request defines. No other kind of call can be async.
- [ ] No code path removes that definition. A call can't be async once the request stops defining its tool, and dropping the definition from a later request of the conversation returns a 400 error, even after the call has ended.
- [ ] The loop never sends a running result for a `wait` call, for a call made by Claude's code in programmatic tool calling, or for a call whose result has `tool_reference` blocks.
- [ ] The design doesn't assume that server tools or MCP connector tools can be async.
- [ ] Slow commands don't depend on an Anthropic-schema client tool (bash, text editor, memory, computer use). Where they did, the agent now has a custom tool for them.

**Context window**

- [ ] Planning leaves room for the short paragraph that the API might add to the system prompt when the wait tool (`wait_20261101`, which lets Claude wait for a result) is in `tools`. The paragraph is excluded from input tokens but takes up context window space.

**The call reference**

- [ ] The team knows that the API's added text gives each async call a short reference for Claude's use alone.
- [ ] No code sends the reference, parses it or treats it as the call's `id`.
- [ ] Anyone reading Claude's responses or thinking, including your users, is expected to be able to see it.
- [ ] Nothing accepts the reference as proof that a result is real.